A logistics company has connected its internal shipment-tracking tools to Claude so that dispatchers can ask about delayed freight. One morning the tools stop responding, and the engineer on call wants to see the status of the link between claude.ai and the company network. She doesn't know where in claude.ai that status lives, or whether her role can open it.

That link is an MCP tunnel in Claude Enterprise, and each tunnel has its own page in claude.ai. The page is reached from **Organization settings > Tunnels**, at https://claude.ai/admin-settings/tunnels. An Owner or a Primary Owner of the organization opens it. If the engineer holds neither role, she asks someone who does to open the page and report what it shows, for example whether the status reads **Ready** or **Needs certificate**.